A freight-tracking startup wants its backend told when long agent sessions change state. The receiver currently runs at an internal hostname over plain HTTP on port 8080, and the team is unsure where to enter that address.

For Claude Managed Agents (beta), the address is registered as a webhook endpoint in the Claude Console, on the Webhooks page at `platform.claude.com/settings/webhooks?workspace=default`. Every endpoint belongs to exactly one workspace, so choose the intended one in the workspace picker.

The current receiver would not qualify. An endpoint URL has to use HTTPS, on port 443, with a hostname that resolves publicly. The team needs to expose the handler at such an address, then register that URL along with the list of event types (`data.type` values such as `session.status_idled`) that the endpoint should receive.